**Q: I put my own `user.id` in `OTEL_RESOURCE_ATTRIBUTES`, yet Claude Code's events show a different value. Can't I override it?**

You can't override `user.id` there. It is a standard attribute, one that Claude Code sets itself in its OpenTelemetry data. When a custom key in `OTEL_RESOURCE_ATTRIBUTES` matches a standard attribute, Claude Code keeps the built-in value in metric datapoints and events.

The exceptions are `client.platform` and the repository attributes, which a custom value can replace. For your own labels, pick keys that don't collide with standard attributes, as in this example:

```bash
export OTEL_RESOURCE_ATTRIBUTES="department=engineering,team.id=platform,cost_center=eng-123"
```